**Several product descriptions in one request?**

*Someone with a catalog to translate asks:* I send one description per Claude API request. If I bundle several into each request, the output should be identical, just faster, shouldn't it?

*Expert:* Faster is plausible, but identical isn't something to assume. Packing several items into one request, where the task allows it, is a way to bring forward the finish time of a job. It also changes what the model reads, since Claude now sees many descriptions together. Run your eval on the packed version and check quality per item, scoring each translation separately rather than the request as a whole.